`--verbose`, or `-v`, makes the terminal view of `ant beta:sessions connect` open with detail already expanded. In this command of Anthropic's `ant` CLI, which follows a Claude Managed Agents session, detail means tool inputs and results, token usage and status events. Ctrl+O switches that detail on or off at any point. For navigation, PgUp and PgDn scroll the transcript; moving upward pauses live following until End is pressed.